# Architecture decision record: hand-written tool handling for a Claude research assistant

**Context.** The assistant uses the Claude API with client tools, which our service runs, and a server tool, which Claude runs internally. One client tool downloads webpages and another performs a slow export.

**Options.** The SDK's tool runner executes tools and sends the results without further code from us. The other path is to read `tool_use` blocks ourselves and return `tool_result` blocks, errors included, which is the route intended for custom control over tool execution.

**Decision.** We write the handling ourselves, because we want to control when and how each tool executes.

**Consequences.**

1. *Mixed turns.* A single assistant turn can call our client tools and also the server tool, with the server tool's result block still missing. Our reply to such a turn is a `user` message containing only `tool_result` blocks. Adding text after them would end the turn early. Where Claude called the server tool directly, the request would then fail with a 400 error naming the unresolved server tool.

2. *Downloaded pages.* Page authors are outside our control and might plant instructions meant to redirect Claude, an attack called indirect prompt injection. Page text is treated as untrusted and passed inside `tool_result` blocks. It stays out of the `system` prompt and out of plain user `text` blocks. Any future tool that reads inbound email, user uploads or third-party APIs follows the same rule.

3. *The slow export.* The optional `status` field on `tool_result` lets us answer the export call before it completes and send the outcome in a later `tool_result` block, in a later message. Making the call async also places requirements on the request and on our loop, which we will meet before enabling it.